**Q: I've used MCP servers with Claude Code for a while, but I haven't found one for pulling content off websites. Which one does scraping?**

Look at firecrawl-mcp-server. Among the existing MCP (Model Context Protocol) servers that work with Claude Code, it is one that adds web scraping capabilities to Claude. You connect it as you would any other server: stop any running Claude Code session, run `claude mcp add` with the name you want and the command that starts the server, and restart Claude Code, which then connects automatically. It can run alongside your other servers, since Claude Code supports combining several.